**Using AWS credentials to archive a vault**

With an AWS access key ID, secret access key and session token, a developer can archive a vault (a store of credentials that agents use in sessions) by signing the request in curl. The key pair goes to `--user`, the token to `x-amz-security-token`, and the region appears in both the hostname and the `--aws-sigv4` value.

```bash
curl -X POST https://aws-external-anthropic.$AWS_REGION.api.aws/v1/vaults/$VAULT_ID/archive \
    --aws-sigv4 "aws:amz:$AWS_REGION:aws-external-anthropic" \
    --user "$AWS_ACCESS_KEY_ID:$AWS_SECRET_ACCESS_KEY" \
    -H "x-amz-security-token: $AWS_SESSION_TOKEN" \
    -H "anthropic-workspace-id: $ANTHROPIC_AWS_WORKSPACE_ID" \
    -H 'anthropic-version: 2026-10-21' \
    -H 'anthropic-beta: managed-agents-2026-04-01'
```

This is the Claude Platform on AWS form of the beta Archive a Vault endpoint.